An eligible Team or Enterprise organization, Claude Code running on self-hosted runners, and Claude Tag already set up are the conditions Anthropic stated on December 18, 2026 for using its beta proxy that adds service credentials to allowed requests from those sessions. That beta is the self-hosted Agent Proxy for Claude Code.